**Following the identity token from disk to the federation rule**

In Workload Identity Federation (WIF), an identity provider can project a JWT into a file, and the Anthropic SDK exchanges that JWT for a short-lived token. Tracing the token through four points shows where each failure arises.

*Point one: the SDK decides whether to exchange.* It needs `ANTHROPIC_FEDERATION_RULE_ID`, `ANTHROPIC_ORGANIZATION_ID` and one of `ANTHROPIC_IDENTITY_TOKEN_FILE` or `ANTHROPIC_IDENTITY_TOKEN`. If one of the three is unset and no profile is active, the result is a missing-credentials report and no exchange. Setting all three, or configuring a profile, gets past this point.

*Point two: the file is opened.* The SDK reads the path lazily, at exchange time. A path that does not exist therefore appears as a file-not-found error on the first request. Confirm that the projected-token volume is mounted and that the variable matches the real location:

```bash
ls -l "$ANTHROPIC_IDENTITY_TOKEN_FILE"
```

*Point three: the token's age is checked.* A file can exist and still hold an expired JWT. Anthropic allows 30 seconds of clock skew; an `exp` claim further in the past than that brings `401 authentication_error`. Verify that the provider is projecting a fresh token and that the SDK is rereading the file.

*Point four: the claims meet the rule.* A verified JWT is still denied with `401 authentication_error` when its claims do not satisfy the federation rule's `match` block. Decode the token and set each claim beside the rule. Letter case matters for `subject_prefix`, and `audience` passes only on an exact element match.

```bash
JWT="$(cat "$ANTHROPIC_IDENTITY_TOKEN_FILE")"
jq -rR 'split(".")[1] | gsub("-";"+") | gsub("_";"/") | @base64d | fromjson' <<< "$JWT"
```